A researcher works on a remote lab server from trains and hotels. On older builds of Claude Desktop, her Code session over SSH would hang on "Reconnecting…" with no explanation, and slow links seemed to cut themselves off.

Claude Desktop v1.40609.0, released 2026-08-27, improved reconnects for SSH Code sessions in four ways. High-latency links stopped dropping their own connection. A network change in the middle of a stream became noticed within seconds. An unreachable host was no longer re-dialed every few seconds in the background. The session also began showing the specific connection error with a Try again button, replacing the generic message or the indefinite "Reconnecting…". If her app predates v1.40609.0, she should update; when a connection then fails, she can read the named error and click Try again.